# Architecture decision record: two Managed Agents environments on Claude Platform on AWS

**Status.** Accepted.

**Context.** We run two agents with Claude Managed Agents (beta) on Claude Platform on AWS. The build agent needs compilers that already live in our own container image. The triage agent needs a memory store, which is a store of files that Anthropic hosts and attaches to a session.

**Decision.** The build agent uses a `self_hosted` environment, where tools execute in our container through a worker that we operate. The triage agent uses a `cloud` environment, where Anthropic runs the container.

**Why not one self-hosted environment?** On Claude Platform on AWS, a session on a self-hosted environment cannot have a memory store attached, and the request is rejected at session create. A `cloud` environment there attaches stores as usual. Moving to Claude Models on Google Cloud (Anthropic managed) would not help, because self-hosted sessions on that platform don't support memory stores either.

**Consequences for the build agent's worker.**

- It authenticates with AWS IAM (SigV4). An API key generated in the AWS Console is the other accepted option. A Console-generated environment key does not work against the AWS endpoint, so we will not create one.
- Its principal gets the managed policy `AnthropicSelfHostedEnvironmentAccess`.
- We own the container's lifecycle and hardening: a non-root user, a read-only root filesystem and dropped capabilities.
- We own networking. The sandbox reaches whatever our VPC and firewall allow.
- `web_search` and `web_fetch` sit outside those network rules, since they run on Anthropic's servers in both environment types. The build agent has no use for them, so we turn them off. Restricting each tool with `allowed_domains` or `blocked_domains` was the alternative.